A florist wholesaler's buyer runs holiday planning in a claude.ai project that is one long conversation, with Claude coordinating the related work. The developer needs its identifier to attach a cost center and assumes that an administrator must export it.

No export is needed. This is a project in the new projects experience, and its ID starts with `chan_`. Anyone who can open the project, including the buyer, can copy the ID from the claude.ai URL: it is the text after `/project/` and before any question mark.

The ID then goes to the Admin API for Claude Enterprise project tags, in beta for eligible organizations. In Python:

```python
import anthropic

client = anthropic.Anthropic()

url = input("Project URL: ")
project_id = url.split("/project/")[1].split("?")[0]

client.beta.organization.apps.projects.tags.update(
    project_id,
    tags={"cost_code": "CC-4410"},
)
```

The shortcut doesn't apply to classic projects, whose `claude_proj_` ID differs from the ID in their URL.